A developer-tools engineer plans to write scripts that rewrite code across hundreds of repositories. Before committing, he wants to know how far rule-based rewriting can go.

Spotify's history offers one answer. Niklas Gustavsson, Spotify's Chief Architect and VP of Engineering, told Boris Cherny on Office Hours that Spotify's original fleet management infrastructure, built to automate changes across thousands of repositories, merged millions of automated pull requests (PRs). All of them relied on deterministic scripts that made code or configuration changes. Cherny characterized this as traditional static analysis, like AST (abstract syntax tree) transformation, and Gustavsson agreed.

The approach worked at volume but quickly hit a ceiling on how complex the changes could be. Gustavsson's explanation was that "code has an enormous API surface," so trying to change it gets very complicated very quickly.